**We don't have a lawyer on hand, and the regulatory-legal plugin is asking whether an attorney reviewed my gap closure. Where does it suggest I look for one?**

The gap-surfacer skill in Anthropic's regulatory-legal plugin points non-lawyers to their professional regulator's referral service, which it calls the fastest starting point. The body to contact depends on where you are. In the US it is the state bar. In England & Wales it is the SRA or the Bar Standards Board. In Scotland, Northern Ireland, Ireland, Canada or Australia it is the Law Society. Anywhere else, the skill says to use your jurisdiction's equivalent. This pointer appears with the attorney brief that the skill provides before a gap is closed or compliance is certified.